**What Claude can change in personal Outlook and OneDrive**

Renaming, moving, creating, updating or deleting a OneDrive file (deletions land in the recycle bin), adding, editing or removing calendar events, inviting attendees, and drafting, sending, categorizing or moving mail to Deleted Items are all things Claude can do with a personal Microsoft account on Free, Pro, Max and Ultra plans. It can't send, forward or draft an email with an attachment, and usage is limited per user. These are the Microsoft 365 connector's write tools, enabled until you switch them off in Tool permissions.